**Q: My mod passes the model's shell command as an argument to a script that inspects it before approval. Will sec-default in Claude Code refuse that as running the call early?**

A gate like that passes. The sec-default mod matches processes that hand a remembered model command to a shell, interpreter or listed wrapper, but whatever follows a script's file in argv counts as that script's data. Some things don't qualify as a script's file. A path that starts `/dev/`, or ends in `stdin` or `fd/<number>`, is not one, judged with dots and doubled slashes taken out. Neither is what follows an interpreter named by an argv item that holds a line break.